**Is the Claude advisor tool generally available, and where does it run?**

*I assumed the advisor tool was GA and only on Anthropic's own API. Do I still need a header?*

Both assumptions need correcting. The advisor tool, which lets an executor model consult a higher-intelligence advisor model mid-generation, is in beta, and your requests must include the beta header `advisor-tool-2026-03-01`. In the Python SDK, you pass it to `client.beta.messages.create` like this:

```python
betas=["advisor-tool-2026-03-01"],
```

Availability also reaches beyond one platform. The advisor tool is offered on the Claude API, on Claude Platform on AWS, and on Claude Models on Google Cloud (Anthropic managed). Its status is beta on all three of them.